**Capacity planning for Claude Sonnet 5.6: how much token throughput do we gain going from Start to Build to Scale on the Claude API?**

The standard input (ITPM) and output (OTPM) tokens-per-minute limits are:

| Tier | ITPM | OTPM |
| --- | --- | --- |
| Start | 2,000,000 | 400,000 |
| Build | 5,000,000 | 1,000,000 |
| Scale | 10,000,000 | 2,000,000 |

Sonnet 5.6 shares this allowance with Sonnet 5.5. The same numbers apply to each of the other Opus, Sonnet, and Haiku groups: Opus 5.6/5.5, Opus 5, Opus 4.x, Sonnet 5, Sonnet 4.6, Haiku 5.5, and Haiku 4.5. Treat them as maximum allowed usage, since they aren't guaranteed minimums. New organizations may begin in the Evaluation tier with lower limits.